**Q: New to running the MCP tunnel stack here. The proxy log says `IP validation failed`. How do I see which address it's unhappy about?**

Look up what your MCP server's hostname resolves to. For an MCP tunnel in Claude Enterprise, run the lookup on the proxy's host, or from a pod in the cluster if you installed with Helm. A `dig` command does the job:

```bash
dig +short docs-mcp.example.corp
```

Swap `docs-mcp.example.corp` for your own server's hostname. Then decide whether the address that comes back is legitimate for that server. Only when it is should you allow another address range in the proxy's settings. Leave IP validation turned on in either case.